A build engineer named Hana runs Claude Code unattended in her pipeline and parses its `stream-json` output. She wants her dashboard to count the tool calls that were turned down simply because no person was there to approve them.

Her settings have `permissions.denyInsteadOfPrompting` on, the key (Claude Code v2.1.319 or later) that denies calls that would otherwise prompt so the session keeps running. With it on, runs that emit a `permission_denied` message in `stream-json` output report this `decision_reason`:

```text
no approval surface in this session; permission request denied automatically
```

Hana's parser can match that string to label those denials. The message is a report of a refused call, so her script has nothing to answer. To allow most of those calls from code, she answers from a `PermissionRequest` hook, because with the setting on Claude Code doesn't ask a `canUseTool` callback or `--permission-prompt-tool`.